Delivery of telemetry to a destination on Claude Platform is governed by rules, is subject to limits and can produce delivery errors. These three topics belong to the feature that also lets a developer propagate `traceparent`. That feature is OpenTelemetry API tracing, which an organization sets up by adding a destination in the Console or via the Admin API and selecting workspaces.